`tool_result` images returned to Claude's computer use and browser use toolsets follow a stricter rule than ordinary images. If such a screenshot or zoom image exceeds the model's long-edge or visual-token limit, the Claude API responds with a validation error and does not downscale it. The application has to resize these images itself before returning them. Other oversized images are downscaled by default, though a developer can set the image block's `transformations` field to have them rejected with an error as well.